Whether a request needs a hand-written beta header depends on the tool that sends it. With the SDK or the `ant` CLI, the header for managing Claude in Slack is added on the caller's behalf. Any other client has to include the value `experimental-claude-tag-2026-10-21` on each request, not just the first one. That value belongs to the Claude Tag API, a beta that configures Claude's Slack channels and workspaces and that is open to Claude Enterprise organizations alone.